A video streaming company runs a Claude Enterprise MCP tunnel on Helm for its content-tagging tools. An upgrade has just failed, and the engineer's instinct is to remove the release and start over.

For a failed upgrade, she leaves the release installed and runs the same `helm upgrade` again. Uninstalling is the repair only when the first install failed.

Any case other than those two also leaves the release installed, and she applies the change in the usual way. If the tunnel uses the company's own certificate authority (CA), running setup takes an extra flag, placed after `-f values.yaml` in the command:

```bash
-f values.yaml --set setup.force=true
```

Throughout, she keeps the `mcp-tunnel` Secret, which can hold a CA already on the tunnel. Setup doesn't run at all if the certificate option is her own server certificate.